Kenji's profile generator describes what a vendor did but misses everything done to it, because his code only follows arrows leaving a node. In a directed graph, half of an entity's context can sit on incoming edges. The Python function `summarize_entity(name)` in the Claude Cookbook knowledge graph guide sends both directions to `claude-sonnet-5-5`:

```python
relations = (
    "\n".join(
        f"- {name} --{d['predicate']}--> {tgt}" for _, tgt, d in G.out_edges(name, data=True)
    )
    + "\n"
    + "\n".join(
        f"- {src} --{d['predicate']}--> {name}" for src, _, d in G.in_edges(name, data=True)
    )
)
```

`G` is a NetworkX `MultiDiGraph` whose edges carry a `predicate`, the relation label. Outgoing edges become lines such as `- name --predicate--> target`, and incoming edges become `- source --predicate--> name`. The combined text fills the "Known relations in the graph" part of the summarization prompt.